**The basic resume loop isn't the whole story for agents and batches**

Appending complete blocks and returning the token is enough to describe a plain long-text turn. A developer whose design involves tools, message threads or the Message Batches API has feature-specific rules to check as well. So does one who expects refusals or relies on server-side fallback, where a refused turn passes to another model, and those two topics have rules of their own. All of these rules are part of Resumable Messages, in beta on the Claude API with the `resumption-2026-10-08` header.